**Q: I read the Skills Over MCP charter hoping to find who owns each task and what's next, but there's no such list. Where do I look?**

The charter leaves that list out on purpose. For the Model Context Protocol (MCP) Skills extension, owners, progress and priorities are maintained in the issues of the modelcontextprotocol/ext-skills repository rather than in the Skills Over MCP Working Group charter:

```
https://github.com/modelcontextprotocol/ext-skills/issues
```

Those issues track proposals, implementation work and coordination. They carry links to SDK or client issues where the implementation lives, so you can start from an ext-skills issue and follow its link to the SDK or client project doing the work.